An unfamiliar document has turned up in one of the Claude Security projects that Tomás looks after as a platform engineer. He wants to ask its author a question, but asking around in chat has found nobody.

The Claude Compliance API activity feed logs the creation of a knowledge document in a Claude Security scan project as `claude_security_knowledge_document_created`, returned as a `ClaudeSecurityKnowledgeDocumentCreated` object. Tomás filters for that type:

```http
GET /v1/compliance/activities?activity_types[]=claude_security_knowledge_document_created
```

Each matching activity carries four fields he can use. `actor` says who created the document. `memory_id` is the memory ID of the new document, for example "mem_...". `scan_project_id`, such as "spj_...", is the scan project that the document belongs to, and `workspace_id`, such as "wrkspc_...", is the workspace that the scan project belongs to.